Monthly cost allocation at a film post-production house runs from a script that labels each claude.ai project with a production code. This month two IDs came back with `404`. One belonged to a project that a producer had deleted after a pitch fell through. The other had been pasted in from an email sent by a co-production partner, which has its own Claude Enterprise organization.

The script uses project tags, labels such as `cost_code` set to `CC-4410` that group Claude Enterprise usage and cost in reports. The Admin API for them is in beta for eligible Claude Enterprise organizations. Its project tag endpoints can neither read nor set tags on a deleted project or on another organization's project, and both kinds of request return `404`. The developer should drop the two IDs from the script's list. Archived projects can stay on it, since their tags remain readable and settable.